**Self-test: routes and upstream servers in the MCP tunnel Helm chart**

Anthropic's Helm chart connects MCP servers reachable from a Kubernetes cluster to Claude through a tunnel. MCP tunnels on Claude Platform are in research preview. Try each question before reading its answer.

**1. Given this file, what hostnames does Claude use?**

```yaml
gateway:
  config:
    routes:
      docs: http://docs-mcp.internal:8080
      search: http://search-mcp.internal:8080
```

`docs.<your-tunnel-domain>` and `search.<your-tunnel-domain>`. Each route key is prefixed to the tunnel domain as a subdomain.

**2. You have four upstream MCP servers. How many route entries do you write?**

Four, one per server. A programmatic-access install also sets `api.wif.federationRuleId` (`fdrl_...`) and `api.wif.organizationId` in the same `values.yaml`.

**3. No MCP server exists yet. What can you test with?**

The sample `hello-mcp` Deployment and Service. Its Python code imports `MCPServer` from `mcp.server`, creates `MCPServer("hello-server")`, registers a `hello` function with `@mcp.tool()`, and starts with this call:

```python
mcp.run(transport="streamable-http", host="0.0.0.0", port=9000, stateless_http=True)
```

**4. Which route exposes that sample?**

Set `gateway.config.routes` to `echo: http://hello-mcp:9000`.

**5. When does `gateway.config.upstream.allowed_ips` belong in `values.yaml`?**

Add it when two conditions meet: the routes point at in-cluster Services, and the cluster's Service CIDR falls outside the standard private ranges, as some managed Kubernetes distributions allocate it. The setting serves upstream IP validation. The sample route in question 4 targets an in-cluster Service, so check the Service CIDR before testing with it on a managed cluster.